**We kept the old release's files from before our self-hosted Claude Managed Agents upgrade. Since then we changed the signing key and removed some access. Can I start the old release from those files as they are?**

Edit them first. The old release's files can bring back access that you removed, along with an earlier signing key. Repeat those changes in the files before you start the old release.

The key matters for workload authorization grants (WAG, in beta). Your server signs a grant, a short-lived JWT that identifies an agent, and trades it for an OAuth access token. Whoever holds the signing key can sign as any agent, and a leaked key works until every authorization server drops it.